**On-call handoff: reading fast mode limits on the Claude API**

Our summarizer sends Messages API requests to Claude Fable 5.2 with `speed: "fast"`, which turns on fast mode for higher output speed. If errors page you tonight, start here.

**Fast mode has its own allowance.** Its rate limit is dedicated and separate from the standard rate limits, so spare standard capacity tells you nothing about it. The fast mode figures are on the Rate limits page in the Claude Console (https://platform.claude.com/spending/rate-limits). Exceeding the limit returns a `429`, and the `retry-after` header on that error says when capacity is available.

**Six response headers describe the current state.** Input and output tokens are tracked separately, each with three values:

| Question | Input tokens | Output tokens |
| --- | --- | --- |
| Maximum per minute? | `anthropic-fast-input-tokens-limit` | `anthropic-fast-output-tokens-limit` |
| How many are left? | `anthropic-fast-input-tokens-remaining` | `anthropic-fast-output-tokens-remaining` |
| When does it reset? | `anthropic-fast-input-tokens-reset` | `anthropic-fast-output-tokens-reset` |

**Triage order for a `429`:**

1. Look at both `-remaining` headers, because input and output each have their own count.
2. If one is exhausted, we are at the fast mode rate limit. Honor `retry-after`, and use the matching `-reset` header to see when that limit resets.
3. If both show room, check whether fast mode traffic jumped recently. Fast mode also has ramp limits, which can produce a `429` after a sharp rise in usage even when we are under the rate limit.

Write the header values and the recent traffic pattern into the incident log so the day shift can tell the two causes apart.